MCP tunnels, a feature of Claude Managed Agents, connect agents to systems that live inside a private network instead of on the public internet. The connection is outbound-only, so no exposed ports or public endpoints are required. Anthropic mentions them while arguing why production agents tend to land on the Model Context Protocol (MCP): such agents increasingly run in the cloud so they can scale and operate continuously, and the systems they need are cloud-hosted too, often remote and behind auth.